Generic answers are what AIs tend to give when they know nothing about a scientist's work, and the remedy is research context that carries over from one session to the next. A collaboration plan and data-sharing rules come even earlier, ahead of handing over any work. That sequence, together with five experiments and seven habits usable with every AI tool, fills the early sections of the Claude Academy course AI Fluency for Scientists (beta).